Legacy zero data retention (Legacy ZDR) is one of the data handling arrangements Anthropic offers, and it is available for Claude in Microsoft Foundry under both hosting options, Hosted on Azure and Hosted on Anthropic. Three conditions attach to it: the customer must be eligible, must ask for it, and must receive Anthropic's approval. A request can be made through the Anthropic account team or through the Microsoft seller.